Lena's team runs its florist agent through a direct API loop but is considering moving it to the SDK or a hosted setup. She needs to know whether the instructions stay the same and how to catch a copy drifting out of date.

In Anthropic's commerce-agents repository, the Agent SDK runtimes pass the same static system text, plus `SKILL_TOOL_ADAPTER`, and the same contracts as the other runtimes. The SDK caches them. The static text is what `build_static_system(config, skills)` in each role's `prompt.py` renders: identity, the most-turns rules, the fence notice and the skill index.

The hosted manifests carry that text as a file named `system.md`. To catch drift, `scripts/check.py` compares `system.md` with the builder's output, so Lena can rely on that script when the config or skills change.